**Two kinds of compaction on the Claude API: which is the default pick?**

*Seeing "on demand" and "token threshold". Same feature? Which one first?*

They are two separate kinds of server-side compaction, the Claude API feature in which Claude summarizes older turns so the summary can replace them. In compaction on demand, you trigger the summary by sending a request. In compaction at a token threshold, the API triggers it when input tokens reach a level you set.

Both are in beta, and each has its own beta header. The header for on-demand compaction is `compact-2026-09-04`.

Start with compaction on demand. It covers more of the common use cases, and it is the one to use wherever it is available.